# Worked example: getting a mod that Claude wrote to run

A developer asks Claude, in an interactive Claude Code session, to write a mod called `git-branch`. A mod is plugin code that Claude Code loads as a hooks module.

**The question stops coming.** She has set `askUserQuestionTimeout` and keeps stepping away. Claude Code asks whether to enable hot reloading in the dialog that `AskUserQuestion` uses, so the timeout applies. After three questions end with no answer picked, hot reloading stays off and Claude Code doesn't ask again. Had she dismissed a question herself, that one wouldn't have counted toward the three.

**Running it another way.** She copies the mod's directory out of the mods folder to `~/mods/git-branch` and starts a new session from her shell:

```bash
claude --plugin-dir ~/mods/git-branch
```

**An option is rejected.** A line starts with the mod's name, then `hooks module did not load: options do not fit plugin.json userConfig:` and a reason. An option failed validation against its `userConfig` field, and here a required field has no value. A number above a field's `max` would produce the same kind of line. The end of the line names the `pluginConfigs` entry in `settings.json`, and she sets the value there.

**An edit breaks the module.** Later she introduces a syntax error. Claude Code writes the mod's name, `hooks module did not load:`, and a reason with the file and line. The same prefix would appear if the module's top-level code threw. This time the reason ends with `; the version loaded before is unloaded`, meaning no version of the mod is running. She corrects the error and runs `/reload-plugins` in the session to load the mod again. Someone who had only installed the mod would ask its author to fix the error.